**Controls with no replacement in Claude Enterprise**

Telemetry opt-outs, the egress list for Code sessions, and locally run managed MCP servers have no replacement once Claude Desktop moves from a cloud provider to Claude Enterprise. Task retention lacks a replacement too, with one exception. In an organization that has the HIPAA configuration applied, the retention setting `cleanupPeriodDays` also applies to tasks, and that includes migrated chats.